**I honestly have no idea how to structure a video. Does Cardboard give you anything to start from, or is it a blank page?**

There are starting points. Cardboard, the AI video editor plugin in the Claude marketplace, offers 50+ templates, which it calls recipes. They cover podcast clips, travel montages, launch videos, product showcases and more. Picking a recipe doesn't lock in the result: afterwards you can refine the pacing, the order and the text until the video feels right. Someone with a recorded podcast episode, for instance, could choose a podcast clip recipe and then adjust its pacing.